**TypeScript project here. Where should I begin with browser use on the Claude API?**

Begin with the SDK. The Claude TypeScript SDK has a browser toolset class, and so does the Python SDK. The class is in beta in both languages. It is the recommended starting point for the browser use tool, which lets Claude navigate, read, and interact with webpages in a browser that your application runs. Starting from a partner's integration is also recommended.

You can instead handle the tool calls yourself. In that case you add a `browser_toolset_20260801` entry to `tools` in a Messages API request, run each `tool_use` block that Claude returns against your browser, and send back a `tool_result` for each one.